# On-call runbook: a scheduled Claude Tag API job has started failing

Use this runbook when a job that reads Slack channels or workspaces by saved ID reports `401` or a `404` with no error code. The Claude Tag API is in beta and serves Claude Enterprise organizations only.

**1. Inspect the headers that the job really sends.** Both must be present:

```text
x-api-key: <Enterprise Admin API key>
anthropic-beta: experimental-claude-tag-2026-10-21
```

A `401` points at the first line: the header is absent, or the API doesn't recognize the key.

**2. For a `404`, run the control request.** List your workspaces with the job's own key and headers and without any filter. Because this request names no resource, a bad ID can't be the reason that it fails.

**3. Act on the control request's status.**

- `404`: every endpoint answers this way when the beta header is missing or when the API isn't enabled for the organization. Add the header, and confirm that yours is a Claude Enterprise organization.
- `200`: an ID in the failed request's path, body or query wasn't found or belongs to another organization. An ID for an Enterprise Grid workspace that isn't set up yet produces `404` too. Go to step 4.
- Anything else: resolve that error before looking at IDs.

**4. Refresh the saved ID.** The channel or workspace was removed or received a different ID. Find a workspace's current ID in the list from step 2. Find a channel by Slack's own IDs.

**Do not discard IDs early.** If the control request failed as well, the saved ID might still be valid. Leave it in storage until listing workspaces succeeds.